**New to this. I see `ant beta:worker poll` and also `ant beta:worker run`. How do the two fit together for self-hosted Claude Managed Agents?**

They pair up when you want your own logic for each piece of work. `ant beta:worker poll` watches Anthropic's work queue. Give it `--on-work <script>` and it runs your script once per work item, for example to start a fresh container for each session. `run` is what goes inside that container as the entrypoint:

```sh
# on the host
ant beta:worker poll --environment-id env_... --on-work <script>

# container entrypoint
ant beta:worker run --workdir <dir>
```

There is one exception. If the session needs memory stores, make the SDK worker the entrypoint, because the CLI worker does not mount them.